In a pull request for a hotel guest-review digest, a reviewer flags `claude-opus-4-5@20251101` as a typo and suggests swapping the at sign for a hyphen. Whether he is right depends on which Google Cloud offering the digest calls, since Claude Opus 4.5 is available through two and they write the date differently.

Claude Models on Google Cloud (Google managed) expects the at sign: `claude-opus-4-5@20251101`. Claude Models on Google Cloud (Anthropic managed) expects a hyphen: `claude-opus-4-5-20251101`, character for character the same as the Claude API model ID.

If the project uses the Google managed offering, the original line is correct and should stay. The reviewer's edit fits only the Anthropic managed one. A comment naming the offering settles it, and the comment can add that Claude Opus 4.5 is deprecated and retires on January 22, 2027.